Compiler developer Anya passes a machine-generated syntax tree through her Claude Code add-on. One pathological input produces an error about nesting depth.

Her add-on is a mod, a plugin with event hooks. On Claude Code v2.1.299 or later, a 28,000-level nesting limit applies in three places:

- A mods API call's arguments, where the call rejects.
- A changed event passed to `next`, outside `ui.render` and async generator hooks such as one on `turn.step`, where `next` rejects.
- A hook's return value, outside `ui.render`, `ui.resolve`, and async generator hooks, where the result is refused.

The two rejection messages end with `nesting deeper than 28000 levels is not supported`, and the notice reporting a refused result includes that text. Anya should flatten the structure, for example into a list of nodes, before handing it over.